An engineering manager at a museum's digital team has two jobs this month: compare candidate vendors for memberships, then build against the winner. He asks which tool suits which job.

Anthropic's article "How to integrate APIs seamlessly" (October 27, 2025) divides the work between two products. It recommends Claude.ai, the browser interface, for evaluating new APIs, understanding authentication requirements, planning error handling before implementation, and researching vendor-specific API behavior through web search. That interface also supports sharing integration approaches with a team.

For the build, the article recommends Claude Code, the agentic terminal tool: generating boilerplate client code, implementing complex authentication flows across multiple files, and creating comprehensive test suites. It calls the terminal integration essential for implementations that touch configuration files, environment variables and CI/CD pipelines.